A lawyer reviewing a draft needs to know which citations still need checking, needs privilege not to be waived by accident, and needs nothing filed, sent or executed without approval. The README for Anthropic's Corporate Counsel Plugin describes a guardrail for each concern: source tags on citations that separate research-tool results from those needing verification, conservative application of privilege markers, and an explicit confirmation step in front of consequential actions. The plugin is `corporate-legal` in the claude-for-legal repository.